Approving one pattern of fixes spares a merchant's staff from going through audit complaints individually. To make that possible, audit results need three properties: an order set by impact, a fix paired with every finding, and groups organized around the kind of fix. Claude is told to arrange its findings this way by catalog-listings, a skill of the merchant agent in Anthropic's GitHub repository anthropics/commerce-agents.